**Q: My forced-failure test for `schema_enforcement_failed` passes using the recursive schema below. Can I call my Claude structured outputs handler fully tested?**

```json
{"type": "object", "properties": {"next": {"$ref": "#"}}, "required": ["next"], "additionalProperties": false}
```

Not yet. With this schema, `content` is either empty or holds only thinking, whether or not you stream. The test confirms that your code notices the stop reason, which models later than Claude 5.5 can return for a schema mismatch. It never exercises JSON that is cut short, and it never exercises strict tool calls, so those paths remain uncovered.

The request is also billed like any other, which matters if the test runs on every commit. Recursive schemas aren't supported, so don't reuse this one outside the test.